Sometimes the sender of a DMCA takedown is correct, and sometimes contesting it costs more than it is worth. In either case the recipient can accept the removal, record the event and make sure no counter-notice deadline problem remains. The price is that the material remains offline, with possible effects on SEO, on accounts subject to strikes policies and on a creator's livelihood. Anthropic's claude-for-legal ip-legal plugin lists this path as Option A, comply, among the four choices its takedown skill presents in respond mode.